**When a configured starting mode is ignored in VS Code or the cloud**

A starting permission mode written in project or local settings doesn't reach conversations launched by the Claude Code VS Code extension, which take it only from user, managed, and `--settings` values. Cloud sessions have a limit on the value instead: `default`, `auto`, `plan`, and `acceptEdits` are honored, while modes such as `dontAsk` and `bypassPermissions` are not. Both limits belong to the Claude Code setting `permissions.defaultMode`.